An admin screen for a podcast show-notes tool has two independent controls: a checkbox that turns Claude's reasoning off and a dropdown for how hard it should work. The Ruby backend calls Claude Opus 5. Some combinations go through, while unticking reasoning with the top two dropdown values yields a 400.

The two settings are linked on Claude Opus 5. The Claude API accepts `thinking: { type: "disabled" }` only when effort (`output_config.effort`) is `high` or lower. Pairing `disabled` with `xhigh` or `max` returns a 400.

The backend can enforce this before calling the Anthropic Ruby SDK: when the chosen effort is `xhigh` or `max`, omit `thinking` or send `{ type: "adaptive" }`, which are equivalent on Claude Opus 5. The checkbox should not be carried over to Claude Opus 5.5, Claude Opus 5.6 or Claude Sonnet 5.6, where `disabled` returns a 400 at every effort.